**For testing history edits against Claude's thinking blocks, should `prefix_mismatch_behavior` be `"drop_block"` or `"error"`? I've seen both suggested.**

Use both, in that order. Each phase runs through your own code against the Claude API, with the beta header `thinking-binding-controls-2026-08-01` and a model with preserved thinking, such as `claude-sonnet-5-6`.

Phase one proves the test can fail. Run a session that makes Claude think, change something on purpose, and send `"drop_block"`. The response then lists every invalid block in `input_transformations` instead of stopping at the first one.

Phase two checks your real behavior. Take the deliberate change out and run your real sessions with `"error"` on every request. Any change your code makes before a thinking block in those sessions produces the 400 error and fails the build.